**Showing which procedure happens at which visit**

An X where a procedure row meets a visit column shows when that procedure is performed. One sample grid of this kind covers informed consent, demographics, medical history and randomization; study intervention administration and concomitant medication review; physical exam, vital signs and performance status; hematology, serum chemistry, pregnancy test, EKG and imaging; adverse event review; other assessments such as immunology assays or pharmacokinetics (PK); and completion of Case Report Forms (CRFs). It is the example Schedule of Activities, meant to be modified as appropriate, in the NIH/FDA clinical trial protocol template within Anthropic's clinical-trial-protocol skill (anthropics/healthcare).